To have Claude revise a passage from inside a document instead of from the chat, highlight the text, leave a comment, and include an @Claude mention. The edit gets made, and a reply from Claude appears in that thread along with an account of what was done and the reason for it. The same select-and-comment action is how you leave notes for human collaborators. This is how commenting works in Claude Docs.